**An interactive popup appears where silent sign-in was expected**

Before a service principal exists in the tenant, a first-time user of the Claude Office add-in may be shown an interactive sign-in popup, and signing in through it works. That fallback is anticipated on first run. Granting admin consent changes it, since the silent route then goes through. Anthropic's claude-for-msft-365-install debug command lists this case among its Entra token failures as "Silent SSO fails, then an interactive popup works".